Giving a running agent a new system instruction on Claude Platform on AWS works with three Fable models (Claude Fable 5, 5.1 and 5.2), four Opus models (Claude Opus 4.8, 5, 5.5 and 5.6), two Sonnet models (Claude Sonnet 5.5 and 5.6) and Claude Haiku 5.5. Those ten also take `role: "system"` messages through that platform's Messages API. Since an agent's `system` field is fixed for the session, the mechanism is a mid-conversation system message, sent in Managed Agents as a `system.message` event that covers the current turn and later ones.